Shadow AI Discovery is the Runlayer feature that detects unsanctioned AI use in an enterprise. Detection is continuous, and it reaches down to individual MCPs (Model Context Protocol integrations) and individual tool calls. Runlayer says the feature provides full user attribution for what it finds. Runlayer itself is an AI security and enablement platform powered by Claude and listed in the Claude Marketplace.